**Q: HubSpot's `get_user_details` shows `onboarded: false` for a portal full of contacts. My understanding is that this flag alone shouldn't block `lead-triage` in the Small Business plugin. Correct?**

Correct. The checklist of the smb-onboard skill in Anthropic's Small Business plugin says to treat the `onboarded` flag as a hint about HubSpot's guided setup, not as the readiness test. Its reason matches your case: a portal with hundreds of contacts can still report `onboarded: false`. The actual test before running `lead-triage`, the recipe that ranks open leads for callbacks, is a contact count. Claude makes one `search_crm_objects` call with limit 1 and reads `total`, and only a total of zero means the recipe would be ranking an empty list.